While tidying a request builder, the developer of a landscaping firm's proposal generator deletes an entry from `tools` that looks unused. The app only writes Word proposals, so why would Claude need to run code?

That entry has to go back. Agent Skills, the packaged instructions and files that Claude loads for jobs like writing a `docx` file, execute through code execution in the container. Listing a skill in `container.skills` makes it available there, and the code execution tool is what runs it. Each Claude Messages API request that uses a skill must carry both. The restored Python call:

```python
response = client.messages.create(
    model="claude-opus-5-6", max_tokens=16000,
    container={"skills": [{"type": "anthropic", "skill_id": "docx", "version": "latest"}]},
    tools=[{"type": "code_execution_20260521", "name": "code_execution"}],
    messages=[{"role": "user", "content": "Draft a patio proposal as a Word document"}],
)
```

The tool type is `code_execution_20260521` and its name is `code_execution`.